CORS headers started to appear in Claude API responses on August 22, 2024, which is how Anthropic added support for using its SDK in browsers. A developer who wants the SDK to run in a web page enables the feature with one option when instantiating the SDK. That option is `dangerouslyAllowBrowser`, and its value must be `true`:

```
dangerouslyAllowBrowser: true
```